A version-control sync of Claude Tag settings normally clears whatever the configuration doesn't declare, by sending `null` through the beta Claude Tag API for Claude Enterprise organizations. One exception is a setting that can't be cleared, so the sync omits it when undeclared and sends it only when declared. That setting, which governs how Claude takes part in a Slack channel, is the reply mode.